**Decision guide: does AI Fluency for K-12 Educators match what a school is looking for?**

A principal or instructional coach weighing the Claude Academy course AI Fluency for K-12 Educators can compare the school's priorities with how Anthropic and Teach For America built it.

**If the priority is that training starts from educators' own views.** The course draws on research with pK–12 educators. The subject of that research was their actual needs, their concerns, and their aspirations regarding AI adoption.

**If staff want material grounded in classrooms.** Real classroom examples in the course were contributed by Teach For America, which played a central role in shaping it. The organization also brought its pedagogical expertise to the material so that it mirrors how educators really teach and learn.

**If the school cares about responsible use as well as productivity.** The partnership reflects a commitment, shared by both organizations, to expand AI Fluency and to empower educators in their teaching practice. Four qualities describe the use of AI it aims for: effective, efficient, ethical, and safe.

**If the leadership team wants to know who the education partner is.** Teach For America has an alumni network of more than 72,000 people, and its work is directed at making sure every child has the foundation to learn, lead, and thrive.

A school whose priorities appear in this list has a matching fact about the course to bring to its staff discussion.